Every `curl` the agent tries comes back unable to resolve the host, yet Helm reported a clean install. The product is a weather-alert digest, and its Claude Managed Agents (beta) sandboxes run through the `cma-sandboxes` chart on a new Google Kubernetes Engine (GKE) Standard cluster with the default setup.

The values file lacks the top-level `gke` setting. On such a cluster the install succeeds without it, but sandboxes can't resolve hostnames. The right value follows the cluster's DNS:

* kube-dns with NodeLocal DNSCache, the default on new Standard clusters: `gke: {dns: nodeLocalCache, kubeDnsUpstreamIP: <address>}`
* Cloud DNS, with or without NodeLocal DNSCache, which Autopilot clusters use: `gke: {dns: cloudDns}`
* kube-dns without the cache: no setting

The digest's cluster needs the first form.